**Choosing the right folder level for a plugin path**

A Claude Code plugin can contain subfolders named `skills/`, `agents/`, `hooks/`, `commands/` or `.claude-plugin/`, which raises the question of which level to hand to the Claude Agent SDK. The answer is one level above those subfolders. A path ending in `/hooks` or `/.claude-plugin` goes too deep. The folder that holds them is called the plugin's root directory, and it is the value that belongs in the `path` of a `plugins` entry.